A decoded Microsoft Entra token names its issuer in the `iss` claim: `https://sts.windows.net/<TENANT_ID>/` in a v1.0 token, or `https://login.microsoftonline.com/<TENANT_ID>/v2.0` in a v2.0 token. Key discovery works for both, since the two URLs share the same JWKS signing keys. The URL string still has to match exactly for Claude API Workload Identity Federation, so copy the `iss` value as it appears into the federation issuer's `issuer_url` field. For a v1.0 token, the fields look like this:

```json
{
  "issuer_url": "https://sts.windows.net/<TENANT_ID>/",
  "jwks": { "type": "discovery" }
}
```